**When is it safe to delete a session that produced files?**

*I like tidy servers. My plan for self-hosted Claude Managed Agents: wait up to five minutes for `session.files_synced`, grab whatever is listed, delete the session either way.*

The "either way" is the risky part. Deleting a session deletes its outputs, so the download has to be complete first.

`session.files_synced` is a preview event that says your server finished copying a turn's outputs. When your wait hits its time limit without it, the turn may have changed no outputs, or your server might still be copying them. In that case, check that you have every file before you delete the session. Events of type `session.error` tell you about outputs that couldn't be stored.